`forceHotReloadPrompt`, which makes Claude Code's `sec-default` plugin ask before mods Claude writes turn on, has known limits listed in the plugin's README. Its question goes through `$.ui.ask`, so a host or a person's already loaded mod can answer it. The yes sits in a file under the plugins directory that anything running as the person can write, including Claude's Bash and Write tools in bypass and in auto while its classifier runs. It covers the session's dev-mods folder only, not Bash, a `--plugin-dir`, other hot-reload folders or the installed-plugins store. If `sec-default`'s own module fails to load, mods load unasked.